**My history builder filters out content blocks with no text. Could that cause a 400?**

*It's a generic cleanup step we've had forever. We're now testing Claude Sonnet 5.6 on the Messages API.*

It can, if the filter removes empty thinking blocks. The API runs a check each time you send a thinking block back: the system prompt, tools, and messages that come before the block must be unchanged. Omitting an empty thinking block from the history can fail that check, even though the block looks like it carries nothing. On Claude Sonnet 5.6, the default result of a failed check is the "bound to a different conversation" 400 error. Exempt thinking blocks from the cleanup step so that the empty ones stay in the history you send.